**Q: I followed a "Model deprecations" link while reading about Claude Opus 5.5. That's an Opus-only list, right? I need the same details for Sonnet and Haiku.**

No, the page isn't specific to Opus. Model deprecations in the Claude Platform docs reports lifecycle status and retirement commitments for every Claude model, so the link you followed is also the one to use for your Sonnet and Haiku models. If your application calls Claude Opus 5.5 for one task and Claude Haiku 5.5 for another, you look both up in the same place instead of hunting for a separate page per model family.

The address is https://platform.claude.com/docs/en/about-claude/model-deprecations.